**Q: With outcomes in Claude Managed Agents, isn't the agent just grading its own homework? I'd expect it to talk itself into a pass.**

A: The grading is not done by the working agent. With outcomes, you write a rubric describing what success looks like, and the agent works toward it. A separate grader then evaluates the output against your criteria in its own context window, so it isn't influenced by the agent's reasoning. When something isn't right, the grader pinpoints what needs to change, and the agent takes another pass. Outcomes was in public beta as part of Managed Agents as of May 19, 2026.